**Q: New to this API. I only want the chats that two particular people created since March. Which parameters do I send?**

Use the Claude API's List chats compliance endpoint with `user_ids[]` for the people and a `created_at.*` filter for the date. Leave `order_by` at its default of `created_at`:

```http
GET /v1/compliance/apps/chats?user_ids[]=USER_ID_1&user_ids[]=USER_ID_2&created_at.gte=2026-03-01T00:00:00Z
```

The time filter is optional, so you can leave it off entirely. Keep update-time options out of a per-user request: `order_by=updated_at` with `user_ids[]` is rejected, and `updated_at.*` filters with `user_ids[]` are deprecated and rejected with HTTP 400 after 2026-09-22. One request accepts up to 10 user IDs.